**Some old onboarding notes tell me to choose between the "Build" and "Scale" plans for the Claude API. Which one should a small team pick?**

Those notes predate October 8, 2024, when Anthropic deprecated both the Build and Scale plans. In their place came one standard feature suite, which was the set of features formerly referred to as Build, along with additional features available through sales.

So the choice your notes describe went away with that change. Where they say "Build," read it as the standard feature suite. If your team needs something beyond that suite, the route announced at the time was to go through Anthropic's sales team. The API pricing page at https://claude.com/platform/api has more information.